A team that wants one purchased balance to pay for its Claude API calls, its playground usage and its Claude Code work gets that from a Claude Console account. The team buys the balance ahead of using the API, and Anthropic applies it to usage at its current pricing. This upfront balance is known as prepaid usage credits, and it is the way most Console organizations pay.